Helium 10 has a listing in the plugins section of the Claude marketplace. The plugin lets users access their Helium 10 data directly in Claude. According to the listing, users can query keyword and ASIN data, analyze campaign performance and profitability, and extract insights from their listings and rank tracking. An active Helium 10 Diamond plan is required to use it.